An environment of type `self_hosted` in Claude Managed Agents runs the agent's bash commands, file operations and code inside a container that you operate. The alternative value, `config.type: "cloud"`, has Anthropic run the container. With self-hosting, the sandbox's filesystem contents and its network egress never leave your environment. Two limits apply. Tool inputs and outputs still flow to Anthropic's control plane, and the `web_search` and `web_fetch` tools still execute on Anthropic's servers in both environment types.